**Q: Which video models does QuickDesign's skill let me choose from for talking-head segments, and which does it favor?**

When more than one model is viable, the QuickDesign skill in anthropics/claude-plugins-community shows a model picker. Its pattern lists three, with the skill's own descriptions.

Seedance 2.0 R2V (reference-to-video) is recommended and is the default for multi-segment UGC. It offers reference labels, an `audio_urls` voice lock and a 4-15s grid, at ~480 credits per 12s.

Sora 2 i2v has cleaner native audio but no `audio_urls`, so the voice will drift between segments. It runs 4, 8 or 12s only, at ~700 credits per 12s.

Kling 2.1 Standard is the cheapest path. It runs 5 or 10s only, so the script needs splitting, and it has no reference grammar.